The deny endpoint for spend limit increase requests, `POST /v1/organizations/spend_limit_increase_requests/{id}/deny`, is idempotent on the `denied` status, so repeating a denial has no further effect. Denying a request that is already denied returns 200 along with the existing resource. An already-approved request is treated differently, and an attempt to deny it is rejected. The contrast lets automation tell a retry apart from a conflicting decision. The endpoint is part of the Spend Limits API, available to Claude Enterprise organizations only, where increase requests are members' requests for higher limits.